Organization resource types in the Anthropic Terraform provider (beta) include the following eight:

- `anthropic_workspace`
- `anthropic_workspace_member`
- `anthropic_service_account`
- `anthropic_workspace_service_account`
- `anthropic_federation_issuer`
- `anthropic_federation_rule`
- `anthropic_federation_rule_workspace`
- `anthropic_external_key`

These cover workspaces and their members, service accounts, identity federation and external keys. On the Claude API they need an organization-level credential, and the Terraform Registry lists any further types.